The memory object model in Claude Managed Agents (public beta) defines three objects, each scoped to the thing above it. A memory store has the prefix `memstore_...`, is scoped to the workspace, and is what gets attached to sessions through `resources[]`. A memory, `mem_...`, is scoped to a store and is one text file. A memory version, `memver_...`, is scoped to a memory and is an immutable snapshot of one mutation.